The **Spend limits** page in the Claude Console, `platform.claude.com/spending/spend-limits`, is where an organization on Claude Models on Google Cloud (Anthropic managed) views its usage tier's monthly spend cap and sets lower limits. **Monthly spend limit** covers the whole organization. Before it's set, it displays the tier's cap, or **No limit set** when the tier has none. A limit requires at least one recipient for spend limit emails, and the Claude Console prompts for one if none has been added.